**Claude Code fails with a message about re-authenticating my "Anthropic profile", and it doesn't even retry. What's going on?**

The session authenticates through an Anthropic credential profile, and the login credential saved in that profile has expired. The profile also holds no refresh credential that Claude Code can use to renew it, so Claude Code stops each request locally without retrying. You see one of these two lines:

```text
Anthropic profile login expired · Re-authenticate your Anthropic profile
Login expired · Run /login to sign in again, or re-authenticate your Anthropic profile
```

Run `/status` to confirm the active credential source and profile name. If your message leads with `Login expired`, run `/login` to sign in again. Otherwise, the renewal path depends on which tool or person created the profile.